Adding a suggested skill during a local session became something a Claude Desktop user could do right where the suggestion appeared. The same became true of plugins that come from the user's personal marketplaces. Both abilities shipped on 2026-08-06 in v1.26832.0, and the place for adding either one is its suggestion card.